# Pull request: replace our homemade `wait` with the platform's wait tool

**Context.** Our build agent calls the Claude Messages API with `claude-sonnet-5-6`. We are adopting async tools (Claude Opus 4.8 and newer models, no beta header of their own), where a slow custom tool call first gets a `tool_result` with `status: "running"` and its output follows in a late result. Requests that contain such results require the platform's wait tool, which Claude calls when it has nothing else to do or say.

**Change 1: rename the custom tool.** We already had a custom tool named `wait` that sleeps between retries. It doesn't count as the wait tool, and one `tools` array can't hold both. It is now `pause_before_retry`.

**Change 2: add the entry.**

```json
{ "type": "wait_20261101", "name": "wait" }
```

Both values are fixed. Beyond them, the entry takes only `max_wait_seconds` and `cache_control`, and both are optional.

**Change 3: exempt the entry from our defaults.** Our request builder adds `strict` to every tool. On the wait tool that yields a 400 error, as do `defer_loading`, `allowed_callers`, `eager_input_streaming` and the other optional tool properties apart from `cache_control`. The builder now skips entries whose `type` is `wait_20261101`.

**Change 4: always send it.** An earlier draft appended the entry at the moment the first slow job started. That edits `tools` in the middle of a conversation, so the prompt cache is invalidated and earlier thinking blocks can be affected. The entry now goes out on a conversation's first request and on each later request that sends `tools`.

**Reviewer note.** This path calls the Messages API from our own loop. The SDK's tool runner would answer a wait call with `Error: Tool 'wait' not found`.